**Our session uses async tools and we raised the concurrency limit. Could a `write` and an `edit` from the same thread collide?**

No. `EnvironmentWorker`, the SDK worker for self-hosted Claude Managed Agents (beta), counts `write` and `edit` as one tool, so those two calls take turns.

The rules apply once `max_concurrent_calls` (TypeScript: `maxConcurrentCalls`; Go: `MaxConcurrentCalls`) is above its default of 1. In an ordinary session, calls belonging to one session thread stay sequential, and only separate threads overlap. A session with async tools is the exception. There, the one-at-a-time rule covers only calls to the same built-in tool. Two `bash` calls wait for each other, as do `write` and `edit`, but calls to different tools are not held back by it, so your tools must be safe to call concurrently.